**I manage a team on Claude Enterprise and I'm trying to understand the Auto router before we enable it. Which models can it send a chat to, what does it base the decision on, and are people stuck with its pick?**

When Auto is selected in the model picker, the router chooses among three models: Claude Haiku 5.5, Claude Sonnet 5.5, and Claude Opus 5.5. It sets an effort level along with the model. The basis for both choices is the first message of each new chat. Nobody is locked in, because members can still switch models at any time. Anthropic announced Auto, its model router for eligible Claude Enterprise organizations, as a beta on December 14, 2026.